**Q: I remember Claude Code's updater giving up with a bare `aborted` the moment the connection hiccuped. It still has no retry, right?**

That describes versions before v2.1.202. In those releases, one dropped connection ended the binary download immediately, and all you saw was `aborted`. Claude Code v2.1.202 and later retry the download when `claude install` or `claude update` loses the connection. If the retries don't recover, you get a fuller message that identifies the failed attempt and the network error:

```text
The connection dropped while downloading the update (attempt 3/3: aborted). Check your network — proxies sometimes cut off large downloads.
```

At that point, run `claude update` again, setting `HTTPS_PROXY` beforehand if your network requires a proxy.